Step 2 of `tres-erp-rule-suggestions`, a skill in the TRES Finance plugin for Claude Code, determines the inventory strategy. Claude reads `org_info.txt`, the file holding the organization's name and cost basis mode, and identifies that mode. The skill calls it "the single most important decision" because it determines the entire inventory rule architecture. The step ends with a "STOP HERE" instruction: Claude must confirm the inventory strategy with the user before going further.